**Briefing: the Email List Growth - Automations.app plugin**

Email List Growth - Automations.app is a plugin listed in the Claude marketplace on claude.com. It packages 16 skills that share one goal, growing an email list, and its listing page offers an "Add to Claude" button for installing it.

*Scope.* The plugin's listing names ten areas that the skills cover. Two are broad goals: email list building and lead generation. Four concern how and to whom a signup request appears on a site: signup popups, triggers, audience targeting and embedded signup forms. The remaining four concern what a visitor is offered or where the signup takes place: content gates, lead magnets, ebooks and landing pages. A content gate keeps some material locked until an email address is submitted, and a lead magnet is a resource offered in return for signing up.

*Channels.* Subscriber capture is not limited to a website. According to the listing, newsletter subscribers can be gathered through social DMs (direct messages), comment keywords, QR codes, offline events, quizzes, referrals and blog traffic.

*Tooling.* The listing states that users can keep working with the email marketing tools they already have. It also mentions Poptin, but only as something a user may optionally try, so Poptin is not a condition of using the plugin.